A construction firm is writing one shared helper that fetches Azure identity tokens for two Claude-powered tools: a bid analyzer on a VM Scale Set and a site-diary summarizer on App Service. The first draft hard-codes a single address.

The helper needs two branches, because in Workload Identity Federation with Microsoft Entra ID the managed identity's local token endpoint depends on the platform:

| Platform | URL | Header | Version |
| --- | --- | --- | --- |
| VMs, VM Scale Sets | `http://169.254.169.254/metadata/identity/oauth2/token` | `Metadata: true` | `api-version=2018-02-01` |
| App Service, Functions, Container Apps | value of `IDENTITY_ENDPOINT` | `X-IDENTITY-HEADER` set to the value of `IDENTITY_HEADER` | `api-version=2019-08-01` |

The first address is the Azure Instance Metadata Service (IMDS). It is not reachable from App Service, Functions or Container Apps, so the summarizer must read its URL from the `IDENTITY_ENDPOINT` environment variable. Either tool then exchanges its token with Anthropic for a Claude API access token.